**Surely the harder the research question, the more it pays to split it between an orchestrator and workers?**

Anthropic's browsing measurements showed the opposite. An orchestrator is a model that delegates work to a worker model. On the full BrowseComp set, a benchmark for browsing agents, Claude Fable 5 working alone reached the accuracy of the orchestrator configuration measured on that set at 22% to 30% lower cost. Delegation won in an easier case: on 10 routine BrowseComp problems that Claude Fable 5 reliably solved, a Claude Fable 5 orchestrator with one Claude Sonnet 5 worker cost about half as much on average. The full set is harder than those 10 problems, and on it the single model was the cheaper route to the same accuracy.